Understood, quantified, manageable risk is the balance a research project should aim for, according to a skill in the Bio-Research plugin of Anthropic's knowledge-work-plugins repository. A project without any risk produces incremental work, so risk is to be befriended instead of avoided. At the other extreme, a project that depends on multiple miracles calls for refinement or avoidance. The scientific-problem-selection skill names this tension the "Risk Paradox".